Three hours into refactoring a billing module, Priyanka watches Claude Code pause and display "Compacting conversation..." although she asked for nothing of the kind. Afterward, Claude still knows the overall plan but seems to have lost a small naming preference she mentioned early on.

What she saw is automatic compaction. The context window, the finite space in Claude's working memory, was approaching its limit. At that point Claude Code compacts the context by itself: it summarizes the important details and removes unnecessary tool call results to free up space, so the session can continue.

The process can lose details, which fits the missing preference. Priyanka can state it again, and anything she wants Claude to remember across sessions belongs in her CLAUDE.md file. Running `/context` during long sessions shows her how full the window is.